**Reusing a Zoom refresh token**

*I stored the refresh token once when the user signed up, and I reuse it every time the access token runs out. That's fine, right?*

That design will fail. According to the zoom-oauth skill in the partner-built Zoom plugin, every Zoom token refresh returns a new refresh token, and the old one becomes invalid. This behavior is called refresh token rotation. An app that keeps sending its original token, or otherwise fails to save the replacement, gets error 4735, meaning the refresh token is invalid. Change your refresh code so that it writes the newly returned refresh token over the stored one on each refresh, then uses that value the next time.